A paralegal, a procurement manager with outside counsel on call, and a founder with no regular attorney would each pick a different answer during setup. The paralegal counts as a lawyer or legal professional, a group that also covers attorneys and legal ops under attorney oversight. The procurement manager is a non-lawyer with attorney access, and the founder is a non-lawyer without regular attorney access. These three categories are the options for the day-to-day user question in the `cold-start-interview` skill of ai-governance-legal, a plugin in Anthropic's claude-for-legal repository.